`[CITE: ...]`, `[VERIFY: ...]` and `[SME VERIFY: ...]` are the three inline markers that appear in skill outputs and drafts from the litigation-legal plugin in Anthropic's claude-for-legal repository. They flag a legal authority to supply, a fact to confirm and a judgment call for expert review, in that order. The plugin's README says of them: "They are not disclaimers — they are action items". It also warns that a draft or triage with unresolved markers is not final, regardless of how polished it reads.